**Keeping one legal matter's files apart from another's**

Unless `Cross-matter context` is `on`, Claude is instructed not to open files belonging to a different matter while triaging in Anthropic's claude-for-legal Privacy Counsel plugin. Context and overrides come from the active matter's `matter.md`, and results are saved in that matter's folder. With no active matter, the user is asked to pick one through `/privacy-legal:matter-workspace switch <slug>` or to answer `practice-level`. In-house users do not see this by default, because `Enabled` is `✗` for them and practice-level context applies. The feature is called matter workspaces, and the `use-case-triage` skill follows these rules.